**Q: New to Managed Agents here. I'd like the Claude agent that answers my Linear issues to have our code available. How does the Linear quickstart handle that?**

The Linear × Claude Managed Agents quickstart (`managed-agents/linear` in anthropics/claude-quickstarts) lists a GitHub repo extension for this. It mounts a repository into the session container. You pass a `resources` entry on `sessions.create`, the call that creates the Managed Agents session:

```
resources: [{type: "github_repository", ...}]
```

The `...` stands for the remaining fields, and the project's CLAUDE.md says to pull exact shapes from the `/claude-api` skill's `shared/managed-agents-*.md` docs instead of guessing. Session-side edits like this one belong in `src/agent.ts`, and the extension is offered after the base bridge works.